A platform engineer at a game studio returns a dozen settings from her bootstrap server, the HTTPS endpoint that gives Claude Desktop its configuration. Most take effect, but a few never appear, and she has been removing fields one by one to find the culprit.

The desktop log answers this directly, since it records each dropped key and the reason. Unapplied keys have likely failed schema validation, are structurally excluded, or were dropped by origin pinning. The log lives at:

- macOS: `~/Library/Logs/Claude-3p/main.log`
- Windows: `%LOCALAPPDATA%\Claude-3p\logs\main.log`
- Linux: `~/.config/Claude-3p/logs/main.log`

A different case looks similar. If Claude Desktop is showing an **Apply settings from your organization?** dialog, individual keys are not the issue: the entire response awaits the user's consent.